`request refused by the agent proxy, not by Google:` starts the body of a 403 that comes from Claude Code's self-hosted Agent Proxy. One cause is a call made with a Google Cloud service account key, because the proxy sends that key's access token only on some Cloud Storage JSON API and BigQuery calls. The remainder of the response body states the reason and what to do, so read it in full. Resumable uploads are refused, which means clients have to be set to upload in one request.